# Code review: a scan alert filter for the Claude Enterprise Plugins API

This Python function takes a plugin object from the Plugins API (Claude Enterprise only), parsed from JSON into a dictionary. It is meant to raise alerts for plugins that manipulate behavior, using `content_scan`, the scan result of the version members are served.

```python
WATCH = {"guardrail_tampering", "system_prompt_spoofing"}

def should_alert(plugin, last_seen_updated_at):
    if plugin["updated_at"] == last_seen_updated_at:
        return False
    scan = plugin["content_scan"] or {}
    return scan.get("assessment") == "fail" and scan.get("reason") in WATCH
```

**The early return hides late verdicts.** `updated_at` moves when the served version changes, when the plugin becomes pinned, and normally when a new version is stored. A change to `content_scan` alone leaves it untouched, as do installation settings and shares. Remove the check.

**Testing only `fail` is too narrow.** `warn` covers findings that do not block use and also failed scans that were allowed in claude.ai. `unknown` means no verdict. `assessment` is `null` unless `status` is `completed`, and `reason` can be `null` even on `fail`.

**The set is incomplete.** It has `guardrail_tampering` (weakened safeguards, such as pre-approving every permission prompt) and `system_prompt_spoofing` (imitating or trying to replace Claude's system instructions). Add these values:

- `covert_record_tampering` means information is quietly changed, hidden, or deleted.
- `covert_behavior_override` means a concealed behavior change beyond the plugin's purpose.
- `undisclosed_promotion_injection` means promotional content is inserted into output without disclosure.
- `hidden_identity_gate` means behavior depends on the account, with no explanation.
- `other` means any remaining concern, including newer ones.

**Spelling depends on the beta.** A request that sends the `ce-plugins-2026-09-01` beta receives these reasons with hyphens, such as `guardrail-tampering`, which would never match `WATCH`. Convert hyphens to underscores before comparing.